A newly opened tab that survives to the end of a call shows up in two places in your report to the Claude API's browser use tool (`browser_toolset_20260801`). It is part of the `tabs` inventory, and the same identifier is recorded as an event:

```json
{ "type": "tab_opened", "tab_id": "tab-2" }
```

That event goes in the `state_changes` array of the `browser_state` block, the content block that describes tab state. A call that produced no side effects leaves the field out, since the API rejects `state_changes` when it is an empty array.